Law school clinics replace their student workforce each term, and two commands in Anthropic's legal-clinic plugin depend on knowing when that happens: `/ramp` for onboarding and `/semester-handoff` for passing cases on. The onboarding command also has to find the clinic handbook that was ingested during setup. The `cold-start-interview` skill in anthropics/claude-for-legal answers both needs in the practice profile it writes, putting the turnover timing under Semester and the handbook's location under Handbook path.